**We run server-side fallback on the Claude API. Can I add `fallbacks` only on the turns of a message thread where I care most about it?**

Not turn by turn. With a message thread, the beta feature (header `message-threads-2026-08-12`) where the server holds the conversation and you send only new messages, the `fallbacks` field is all or nothing. Either every request of the thread includes it, or none does.

Make the choice when you send the create request that starts the thread. If that request has `fallbacks`, include the field on each continue request that follows. If the create request goes without it, leave it off the continue requests too. Code that builds both kinds of request should apply the same decision to each.